Running arbitrary code on a Linux computer that is both persistent and hardware-isolated is the role that one Claude marketplace listing assigns to its execution environment. That environment is called a Sprite, and the description comes from the listing for the Sprites plugin, whose MCP server lets Claude create and manage a user's sprites.